Deleting a database row is the sort of action that should not start while Claude is still streaming, even if the tool call asking for it has arrived. A safety classifier may yet stop the response for a possible policy violation, and the app would have acted on output that ends up refused. On Claude Platform, the safe order is to receive the stop reason first and run state-changing tools second. A stop reason of `"refusal"` marks a streaming refusal.